# Troubleshooting: the start of a conversation is missing from a Claude API span

**Symptom.** You trace Claude API requests with OpenTelemetry in Full content mode, which puts prompts and responses into spans (the individual steps of a trace). On long conversations, the request span lacks the system prompt and the first messages.

**Confirm it.** Look for `anthropic.content.truncated` on the span. A value of `true` means that the Anthropic SDK or the Claude API shortened the content to fit the limit.

**Cause.** By default a span carries at most 0.75 MB of content. That is room for a 200k-token context window of English text, and it sits under the 1 MB request limit that many observability platforms and proxies enforce. A destination whose **Provider** is a partner platform gets a Console-chosen limit that the platform accepts.

Shortening follows a fixed pattern:

- A request span gives up the system prompt and the earliest messages first.
- A tool span loses blocks from the end of the tool result.
- Images and documents are represented only by their type.

**Fix.** If your platform accepts bigger payloads, raise the limit or remove it. About 4 MB is needed for a full 1M-token context window. For spans from the SDK, the setting is `traces.max_content_bytes`, spelled as follows in these languages:

| Language | Setting |
|---|---|
| TypeScript, Java, PHP | `traces.maxContentBytes` |
| C# | `Traces.MaxContentBytes` |
| Go | `option.WithOpenTelemetryTracesMaxContentBytes()` |

**The opposite problem.** When the observability platform, or a proxy in front of it, rejects large requests, lower the same limit instead.